While writing tests for a flashcard generator's usage logger, a developer wonders whether the stored-token numbers in a Claude API response should be added together or whether some repeat others. With prompt caching, which reuses a processed prompt prefix, `usage` can look like this:

```json
{
  "input_tokens": 2048,
  "cache_read_input_tokens": 1800,
  "cache_creation_input_tokens": 248,
  "output_tokens": 503,
  "cache_creation": {
    "ephemeral_5m_input_tokens": 148,
    "ephemeral_1h_input_tokens": 100
  }
}
```

The `cache_creation` object splits cache writes by lifetime, 5-minute and 1-hour. `cache_creation_input_tokens` equals the sum of its values: 148 + 100 = 248. A logger that adds all three numbers counts the writes twice, and the equality makes a good test assertion.

Total input is `cache_read_input_tokens` plus `cache_creation_input_tokens` plus `input_tokens`, here 4,096. The `input_tokens` field covers only tokens after the last cache breakpoint.